Uncapped data breach liability is existential, so a Data Processing Agreement review asks whether liability sits within the MSA cap or apart from it. "Commercially reasonable" deletion has no clear meaning, and a deletion/return clause should instead supply a backup carveout, certification and a timeline after termination. Transfers abroad call for an identified mechanism, supplementary measures and a reference to a transfer impact assessment. An audit clause should allocate cost and state notice, frequency and method, either report or on-site. These are the views of dpa-review, a privacy-legal plugin skill in Anthropic's claude-for-legal GitHub repository.